Mariana runs a four-person team at a logistics startup, and a contractor has told her that Claude Code can now do recurring work without anyone sitting at a terminal. Before she builds a weekly process around it, she wants to know when the feature arrived and how finished it is.

The feature is routines in Claude Code. Anthropic introduced routines on April 14, 2026, and released them as a research preview. A routine is a Claude Code automation that is set up once and then runs on a schedule, from an API call or in response to an event. Anthropic's announcement described them as repeatable routines that work a backlog, review PRs and respond to events in the cloud. For Mariana's planning, the two points to record are the launch date of April 14, 2026, and the research preview status at launch.